# Operator's checklist: Claude apps gateway behaviors that clients don't reveal

Some conditions in a Claude apps gateway produce no error for the client. Review these four when you operate one.

- [ ] **Lost telemetry.** The gateway forwards telemetry to the destinations configured in `gateway.yaml`, but it keeps no copy, no queue, and makes no second attempt. An export that can't reach a destination is gone, while the client that sent it is still told it succeeded. Monitor the gateway log, where a failing destination triggers a warning.

- [ ] **Long waits on other providers.** `timeouts.upstream_ttfb_ms` bounds time to first byte, the wait for the response headers from the upstream that serves inference. Its default of 120000 is narrower than it looks: with the key unset, it covers only `provider: anthropic` upstreams, and the gateway gives any other provider up to one hour to start responding. After the headers arrive, no wall-clock cap applies to the streaming body.

- [ ] **A header setting that does nothing.** The total headers of a request are limited to 256 KiB, with `431` returned beyond the limit. `limits.max_request_header_bytes` starts unset and works only downward, so a value larger than 256 KiB leaves the limit where it was.

- [ ] **Public clients being served.** With `access_control.allow_cidrs` empty, a request from outside the private address ranges is answered like any other. The gateway records it with a log warning and an `access.public_client` audit event containing the client IP, and does so just once per process, so a single event doesn't mean a single request. Link-local sources in `169.254.0.0/16` and `fe80::/10` never trigger it, nor do health probes to `/healthz` and `/readyz`.